**Two boards, two rule sets, one piece of code**

Henrik administers two forums for a hobby publisher, one on knitting and one on model trains. He is about to copy his screening script so that each board can have its own rules.

No copy is needed with the prompt-based approach in the Claude Cookbook recipe "Building a moderation filter with Claude" (published March 3, 2024). A key benefit is that rules change by editing the descriptions or examples under "BLOCK" and "ALLOW". Its function, written with Anthropic's Python SDK for `claude-haiku-5-5`, takes those guidelines as an argument:

```python
from anthropic import Anthropic

client = Anthropic()
MODEL_NAME = "claude-haiku-5-5"

def moderate_text(user_text, guidelines):
    prompt_template = """
You are a content moderation expert tasked with categorizing user-generated text based on the following guidelines:
{guidelines}
Here is the user-generated text to categorize:
<user_text>{user_text}</user_text>
Based on the guidelines above, classify this text as either ALLOW or BLOCK. Return nothing else.
"""
    prompt = prompt_template.format(user_text=user_text, guidelines=guidelines)
    response = client.messages.create(
        model=MODEL_NAME,
        max_tokens=1024,
        output_config={"effort": "low"},
        messages=[{"role": "user", "content": prompt}],
    )
    return "".join(block.text for block in response.content if block.type == "text").strip()
```

The recipe itself calls this one function with general guidelines first and rollercoaster forum guidelines afterward. Henrik writes one guidelines string per board and passes the matching one.